With 3–5 Claude Code sessions open side by side, it helps to know instantly which one you are looking at. A distinct prompt input color for each session gives that visual cue. The command that sets it is `/color`, which ships with Claude Code as a built-in command.